Every time her studio ships a game update, release manager Aiko wants to leave a note about it in Grafana. Sometimes a note is wrong and has to go, and now and then she needs to look back over the notes and their labels.

Her needs line up with the annotation tools of the Grafana MCP Server. That server is a plugin in the Claude marketplace on claude.com, described as giving access to Grafana dashboards, datasources, alerting, and more. Its tool list includes four tools with "annotation" in the name:

- `create_annotation`, for adding one
- `delete_annotation`, for removing one
- `get_annotations`, for retrieving them
- `get_annotation_tags`, for retrieving their tags

Together the names cover creating, deleting and reading. Aiko can connect the plugin from its listing, where the link reads "Add to Claude".